**Q: What problems was Montgomery County Food Bank actually trying to solve when it turned to Claude?**

Non-food work was piling up on a lean budget. With 96% of donations going directly to programs, the Texas food bank had little room for anything other than food. Its Claude case study names three pressures. About 25% of the pounds entering the warehouse were non-nutritious items such as paper goods, bicycles and pool floats, and staff and volunteers spent hours sorting them. Drivers and operations staff serving 96 partner agencies built up overtime because the food bank accepted every requested delivery time. Donor, email and volunteer records also sat in separate platforms with gaps between them. President and CEO Scott Burns said, "Our default was to sort everything."